**Worked example: what belongs in a gap inventory**

In Anthropic's six-step process for code migrations with Claude Code (article of July 16, 2026), step 1 creates a rulebook, a dependency map and a gap inventory. The inventory records where code needs refactoring and not merely translation. It follows the rulebook, since it consists of what the rulebook's defaults won't cover, and both are then checked in a joint audit. Two ports show what a gap looks like.

For Bun's move from Zig to Rust, the gap was manual memory management, which C and C++ handle the same way.

```zig
fn readConfig(allocator: std.mem.Allocator) ![]u8 {
    const buf = try allocator.alloc(u8, 1024);
    // ...fill buf...
    return buf; // caller must free this — but only the comment says so
}
```

A caller that omits `defer allocator.free(buf)` still compiles, and the leak appears only at runtime.

```rust
fn read_config() -> Vec<u8> {
let buf = vec![0u8; 1024];
// ...fill buf...
buf // ownership moves to the caller; memory is freed automatically
}
```

Rust drops the memory automatically. Using the value after it has moved, or freeing it twice, fails to compile.

Mike Krieger's Python-to-TypeScript port faced a gap in interfaces and contracts.

```python
def register(handler):
    handler.setup()
    return handler.run({"retries": 3})
```

Any object with `.setup()` and `.run()` is accepted here, and learning which objects are really passed in means reading the whole codebase. TypeScript needs the contract written down before the code compiles.

```typescript
interface RunResult { ok: boolean }

interface Handler
{ setup(): void;
run(opts: { retries: number }): Promise<RunResult>;
}

function register(handler: Handler): Promise<RunResult> {
handler.setup();
return handler.run({ retries: 3 }); }
```

In each pair, the original language leaves something implicit: who frees the buffer, or what shape the handler has. The gap inventory file captures that knowledge.